**InvokeModel: comma-separated string or array for betas?**

*Amazon Bedrock InvokeModel, Claude, two betas. Can I copy my comma-joined header value over as is?*

Split it up and move it. Amazon Bedrock's InvokeModel API doesn't look at a header for Claude beta names; it takes them from the request body, in an array called `anthropic_beta`, with each name as its own element:

```json
"anthropic_beta": [
  "thinking-binding-controls-2026-08-01",
  "mid-conversation-tool-changes-2026-07-01"
]
```

The names are spelled as on the Claude API, though you should confirm that the platform accepts each one, because not every platform accepts every beta. This body form is specific to InvokeModel. Claude in Amazon Bedrock through `bedrock-mantle` endpoints uses the `anthropic-beta` header instead.